What counts as slow for a product that calls the Claude API? The answer is the delay its users actually experience before a task is completed, which for an agent can span many requests. Once that delay is identified, the next question is where it originates. It may be a late start, a long gap before anything usable appears, a late completion, or a low token rate. These four sources are tracked as time to first token, time to first visible output, time to finish and output speed.